`user.id`, the end-user attribute that the Claude API sets on its OpenTelemetry spans from a baggage entry, can go missing for four reasons:

1. The W3C baggage propagator isn't registered with OpenTelemetry. C# doesn't need this check.
2. A TypeScript application hasn't registered a context manager.
3. The ID contains an email address, so the API drops it.
4. Your organization has a HIPAA or FERPA data-handling restriction with Anthropic, under which the API doesn't set the attribute.

Baggage here means the key-value pairs in a request's W3C `baggage` header.